**Q: How do I replace the refresh token on an MCP OAuth vault credential with the Claude API, and can I get rid of the scope I stored earlier?**

Both changes go in the `refresh` object inside `auth` when you call the beta Update a Credential endpoint (`POST /v1/vaults/{vault_id}/credentials/{credential_id}`). That object has three optional fields. `refresh_token` (1 to 8192 characters) replaces the stored OAuth refresh token. `scope` (up to 8192 characters) is the new OAuth scope for refresh requests, and an empty string clears the stored scope. `token_endpoint_auth` updates the authentication parameters for the token endpoint.

This body replaces the refresh token and clears the scope:

```json
{
  "auth": {
    "type": "mcp_oauth",
    "refresh": {
      "refresh_token": "NEW_REFRESH_TOKEN",
      "scope": ""
    }
  }
}
```